Your very first workspace on Claude Platform on AWS is made by hand in the AWS Console, ahead of any use of the Anthropic Terraform provider. The provider block for this platform already requires a workspace ID, so there has to be a workspace to name. Note which AWS region that workspace is in, because the provider must be set to the same one. The argument that receives it is `aws_region`: a workspace in `us-west-2` means writing `aws_region = "us-west-2"` alongside `platform = "aws"`.